For AI-assisted observability work in Grafana Cloud without installing anything locally, the Claude plugin marketplace lists a hosted MCP (Model Context Protocol) server. According to the marketplace listing, it needs no local installation, and its page offers an "Add to Claude" link. The plugin that provides this server is named Grafana Cloud.